**Three outcomes of a request that pauses after compaction**

With threshold compaction (beta on the Claude Messages API, header `compact-2026-01-12`), a `compact_20260112` edit that sets `pause_after_compaction` gives the application a chance to reinsert recent turns after the summary. Python code that keeps recent turns sorts each response with one lookup:

```python
compaction_block = next(
    (block for block in response.content if block.type == "compaction"), None
)
```

`stop_reason` is a poor guide for this, since a blocked summary yields `"refusal"` instead of `"compaction"`.

**Outcome A: no block.** No follow-up call is made, and the response is appended as it stands.

**Outcome B: a block whose `content` is not `None`.** A summary exists, so the history is rebuilt from the block and the kept turns. Those turns keep their text and tool blocks unchanged, and their thinking blocks are removed. An assistant turn that ends up with no content is left out entirely. (Async tools require extra checks before any messages are discarded.)

**Outcome C: a block whose `content` is `None`.** There is no summary to stand in for the conversation, so the history stays complete.

Outcomes B and C both need a second call to obtain Claude's reply. It is the same call in each case, and only the state of `messages` differs:

```python
response = client.beta.messages.create(
    betas=["compact-2026-01-12"],
    model="claude-opus-5-6",
    max_tokens=16000,
    messages=messages,
    context_management={"edits": [{"type": "compact_20260112"}]},
)
```

All three paths finish by appending the final response and extracting its reply with `next((block.text for block in response.content if block.type == "text"), "")`, which gives the first text block's text, or an empty string when there is none.